An identity administrator at a retail chain kicked off several refreshes of the company directory into Claude on the same afternoon. Some staff records still look stale, and he cannot tell which refresh succeeded. Matching them by timestamp in a spreadsheet has not helped.

The Compliance API activity feed (`GET /v1/compliance/activities`) records directory resyncs with three types. `org_directory_resync_started` means a resync was started asynchronously, `org_directory_resync_completed` means it completed successfully, and `org_directory_resync_failed` means it failed. Since the start is asynchronous, the started record alone does not tell him the outcome.

All three carry `resync_uuid`, a string holding the UUID of the directory resync run. Filtering on the three types through `activity_types[]` and grouping results by `resync_uuid` pairs each start with its completion or failure.